**Briefing: which organization endpoints in the Claude API beta reference carry a Legacy or Deprecated label**

Anthropic's beta reference for the Claude API attaches two status labels to endpoints under `/v1/organizations`. A set of reporting endpoints is marked [Legacy], and the tunnel endpoints are marked Deprecated.

*Marked [Legacy].* Get Messages Usage Report, `GET /v1/organizations/usage_report/messages`, reports an organization's Messages API usage aggregated into time buckets. Get Cost Report, `GET /v1/organizations/cost_report`, reports the organization's Claude API costs in USD in daily buckets. Four more sit under `/v1/organizations/analytics/`. Each is a GET that covers a date range:

- `usage_report` gives token usage over time.
- `user_usage_report` gives token usage per user.
- `cost_report` gives cost in USD over time.
- `user_cost_report` gives cost in USD per user.

*Marked Deprecated.* All five tunnel endpoints and all four tunnel certificate endpoints have this label:

```
GET  /v1/organizations/tunnels
GET  /v1/organizations/tunnels/{tunnel_id}
POST /v1/organizations/tunnels/{tunnel_id}/archive
POST /v1/organizations/tunnels/{tunnel_id}/reveal_token
POST /v1/organizations/tunnels/{tunnel_id}/rotate_token
POST /v1/organizations/tunnels/{tunnel_id}/certificates
GET  /v1/organizations/tunnels/{tunnel_id}/certificates
GET  /v1/organizations/tunnels/{tunnel_id}/certificates/{certificate_id}
POST /v1/organizations/tunnels/{tunnel_id}/certificates/{certificate_id}/archive
```

The first five lines list tunnels, fetch one tunnel, archive it, reveal its token and rotate its token. The last four create a certificate, list certificates, fetch one certificate and archive it.

A review of existing code should note that two different legacy paths end in `cost_report`: one directly under `/v1/organizations/`, with daily buckets, and one under `/v1/organizations/analytics/`, named Get Cost Over Time.